**Filtering profiles by enforcement status and fetching eligibility lists**

Listing user profiles by enforcement status, reading `enforcement_status`, `enforcement_actions` or `programs`, and listing, retrieving or downloading eligibility lists all became possible from TypeScript on 2026-12-07. The resource that gained them was aligned with its generally available counterpart at the same time: identical fields, with `policy_attestations` as the one extra, no beta value sent by default, and the enrollment URL method preserved. That resource is beta user profiles, as changed in Anthropic TypeScript SDK 1.18.0.